`usageTags`, a beta managed setting in Claude Desktop, received two new options in v19.28495.1 (2026-12-15), a release entry that also covered 19.28495.0. The first option, `chatsAndSessions`, takes one of three values: `off`, `optional`, or `required`. When it is unset, it is `off`. The second new option is `header`.